`always_allow` is the default permission policy of the agent toolset in Claude Managed Agents (beta). A permission policy determines whether a tool call needs approval. Under this default, `bash` commands run without approval. In a cloud environment with `unrestricted` networking, that means nothing pauses the agent's outbound requests unless the developer changes the policy, for example by setting the `bash` tool to `always_ask` or `auto`.